A Claude Managed Agents session that goes idle with `requires_action` after a custom tool call is waiting for the application, not for the sandbox. The application's own process executes the work, such as a pymongo query, and replies with a `user.custom_tool_result` event. This arrangement, where the application defines the tool and also runs it, is the host-side custom tool pattern. With the Anthropic Python SDK's beta surface, the pause is detected on a streamed event `ev`:

```python
if ev.type == "session.status_idle" and ev.stop_reason:
    if ev.stop_reason.type == "requires_action":
        ...  # run the query in your process, then send user.custom_tool_result
```